Drafting patent claims is a specialist craft that needs a patent agent or patent attorney, according to the README of Anthropic's claude-for-legal IP plugin, and it should not be handed to a generalist tool. A practice that needs claims written therefore keeps its patent prosecution specialist. The tool meant to sit beside that specialist, with claim drafting deliberately excluded, is the IP Counsel Plugin (`ip-legal`).